**What values can `thread` take in a Claude Messages API request, and what goes in the body with each?**

In the message threads beta (header `message-threads-2026-08-12`), the `thread` parameter has two shapes.

```json
"thread": {"type": "create"}
```

This one opens a thread. Its request holds the full conversation, together with `system` and `tools`, just as you would send them without a thread.

```json
"thread": {"type": "continue", "previous_message_id": "<previous id>"}
```

This one extends a thread. Its request holds only the messages added since the previous response, and `previous_message_id` is that response's `id`. Leave `system` and `tools` out of a continue request, since the thread keeps the values it was created with.